**Can one citation span neighboring passages?**

Yes. A single search result citation in the Claude Messages API may cover a run of adjacent text blocks from the `content` array of one `search_result`, and the quoted passage in `cited_text` is their complete text concatenated. The opposite extreme, a citation covering nothing, cannot happen, so code needs no branch for zero blocks. That guarantee comes from the rule that `end_block_index`, the exclusive end, is always larger than `start_block_index`.